**Token counts from logs stand in for measurements**

A user deciding whether to approve a measuring budget needs a figure before any Claude API request has been sent for the experiment. Existing logs, or the code itself, supply token counts for that purpose, used with the Models Overview and Pricing documentation as they currently stand. The number that results is offered as a range labeled an estimate. This is how a measured latency search, which weighs many changes on an eval, is priced ahead of its baseline run.